**A note to a new teammate taking over our "sign in with Claude" integration**

You already know OpenID Connect, so most of this feature will look familiar. The sign-in flow and the ID token follow OpenID Connect Core 1.0, and the discovery document follows OpenID Connect Discovery 1.0. Pushed authorization requests (PAR, RFC 9126) are available but optional. Signing in with Claude is a Beta Service, so expect that endpoints, parameters and behavior might change.

Two known exceptions to the standards will affect your work. First, ID tokens are signed with ES256 unless the app is switched to RS256 in the Claude Console. OpenID Connect treats RS256 as the default, so don't carry that assumption into signature checks. Second, an app has no way to require the person to sign in to Claude again.

Next, learn the failures that never reach our callback. A standard authorization request ends on an error page, without redirecting back to us, in two situations:

1. A parameter is missing or invalid. Correct the request in our code.
2. The request asks for a scope that isn't allowed for our app. Enable it from the app's **Permissions** tab, or remove it from the request.

When the redirect does arrive with `access_denied`, don't record it as a refusal. The person might have declined, or might have been unable to approve. Some people can't approve any sign-in request. One example is a person whose only memberships are Claude Enterprise organizations, where one of those organizations has verified their email domain. Our screen should state that the sign-in didn't complete and present another way to log in.